**Plan a session-free window to retire the public key**

Retiring the placeholder key of self-hosted Claude Managed Agents, which blocks upgrades from 0.17.0 or earlier, needs a period with no sessions on the running release. Clients and your own workers stop first, and sandboxes get time to save memory store files. Logs are captured before the server restarts. After the restart, the old value earns a `401` error, so clients receive the new key before they and your workers resume. That key comes from `openssl rand -hex 32` and goes in `CMA_SERVER__API_KEY`.